**I came across something called Ultralytics YOLO in the Claude marketplace. What does it actually add to Claude?**

Ultralytics YOLO is a plugin listed in the Claude marketplace at claude.com/marketplace/plugins/ultralytics-yolo. It provides agent skills for Ultralytics YOLO and for Ultralytics Platform. According to its listing, the skills cover model selection, dataset annotation, training, tuning, inference, export and deployment.

The listing names several ways in which that work can be done: the Platform web UI, the Python package, and two command-line tools, the `yolo` CLI and the `ul` CLI. So the plugin addresses people who work in the browser as well as people who work in code or in a terminal.